**Getting a busy Slack help channel answered and sorted**

A team that runs a Slack channel like #design-requests needs each post answered, recognized as a repeat, or passed to the right person. It also helps to see the week's requests summed up in one place. Claude Tag covers both jobs once two setup messages are pasted into the channel, one after the other. The first gives Claude a standing role, so tagging `@Claude` on a request produces an in-thread answer, a duplicate flag or a routing. The second schedules the weekly rollup, which Claude publishes at the top level of that channel.